Amara, a facilities developer at a university, copied the address her room-booking MCP server printed at startup and added it to Claude Code. She wants to know whether the link works before she starts a session.

The command for that is `claude mcp list`, which checks Claude Code's connection to an MCP server. Hers printed an error:

```plaintext
rooms-http: http://localhost:8000 (HTTP) - ✘ Failed to connect — MCP endpoint not found at http://localhost:8000. Check the URL in your MCP config.
```

The URL is missing its path. An MCP server's URL needs the path, which is `/mcp` by default in the MCP Python SDK, and the startup line doesn't include it. With the full URL in place, the same check reports success:

```plaintext
rooms-http: http://localhost:8000/mcp (HTTP) - ✔ Connected
```